A developer at a logistics company is building a tool that summarizes shipment exception reports. Her organization has an agreement under which Anthropic does not store prompts or responses at rest after the API response returns, except where needed to comply with law or combat misuse. She wants to add code execution to total the delays, and she assumes it is covered because it also uses `/v1/messages`.

That assumption is wrong. Her agreement, legacy zero data retention (Legacy ZDR), applies to the Claude Messages API and the Token Counting API only for features listed as eligible in Anthropic's feature eligibility table. Sharing the `/v1/messages` endpoint is not enough: a feature marked "No" in the table is outside the arrangement, and code execution is one such feature. She should look up each feature in the table before relying on Legacy ZDR for it.